When every press of Backspace removes an entire word in Claude Code on Windows, the cause is the terminal: it transmits `^H` for the plain Backspace key, and Claude Code interprets that as Ctrl+Backspace. The behavior most people want is one character erased per keystroke, for both Backspace and Ctrl+H. To get it, give the environment variable `CLAUDE_CODE_BS_AS_CTRL_BACKSPACE` the value `0`.